**Q: If someone changes my Bedrock coordinator's agent list outside Terraform, the next plan will always flag it, won't it?**

Not always. In the Anthropic Terraform provider's `anthropic_beta_bedrock_agent` resource, a Managed Agents agent on Amazon Bedrock, each entry in `multiagent.coordinator.agents` uses either an `agent` attribute, with optional `id` and `version`, or an empty `self` attribute, which allows recursive self-invocation. The list names the agents that the coordinator may spawn as session threads.

```terraform
multiagent = {
  coordinator = {
    agents = [
      { agent = { id = "<agent ID>", version = 1 } },
      { self = {} },
    ]
  }
}
```

If the `self` entry is replaced with another agent outside Terraform, the plan does not show the change.